Applications arriving at Claude Opus 5.6 from Claude Opus 4.1, 4.5, 4.6, 4.7, or 4.8 are advised to try letting the model know its token allowance for an entire agentic loop. The Messages API feature that conveys this number is the task budget. It is a beta feature, and requests that use it must include the `task-budgets-2026-03-13` beta header.